Ten tools, split evenly between two prefixes, appear on one finance listing in the Claude marketplace. Five start with `list_`: `list_my_cards`, `list_my_expenses`, `list_my_limits`, `list_users` and `list_users_by_name_or_email`. The other five start with `get_`: `get_card_by_id`, `get_expense_policy`, `get_reimbursement_payout_date`, `get_user_by_id` and `get_user_myself`. Together they make up the tool list of the Brex integration, which connects Brex to Claude under the tagline "Intelligent finance automation".